**Test plan: per-message effort through the Amazon Bedrock InvokeModel API**

*Scope.* These tests cover a client that calls Amazon Bedrock (`bedrock-runtime`) and uses per-message effort, a beta feature that changes the effort level for later turns by means of a system message with empty content.

*Test 1: the beta value is in the body.* On `bedrock-runtime`, the value belongs in the request body's `anthropic_beta` array instead of in a header, which sets this route apart from the other platforms. Assert that the body contains this fragment:

```json
"anthropic_beta": ["mid-conversation-output-config-2026-07-01"]
```

*Test 2: no other beta is assumed.* Beta values open up experimental features and new model capabilities before they join the standard API. Per-message effort requires only `mid-conversation-output-config-2026-07-01`, so a request carrying that single value should be accepted.

*Test 3: the effort message has the right shape.* Assert that `messages` includes an entry like the one below and that the top-level effort value is unchanged from earlier requests:

```json
{"role": "system", "content": [], "output_config": {"effort": "low"}}
```

*Test 4: the model is one of six.* Parameterize over the `bedrock-runtime` list: Claude Fable 5.2, Claude Mythos 5.2, Claude Fable 5.1, Claude Opus 5.6, Claude Opus 5.5 and Claude Sonnet 5.6. The client should refuse to add the message for any Haiku model, and for any Sonnet model other than Claude Sonnet 5.6.

*Test 5: failover stays on shared models.* Amazon Bedrock and Claude Platform on AWS keep lists of their own, separate from the `bedrock-runtime` list. If the client can switch among all three AWS routes, restrict those cases to Claude Fable 5.1 and Claude Opus 5.5, since no other model appears everywhere on AWS.